**Exact command to add Asana V2 MCP to Claude Code?**

Run this in your own terminal:

```bash
claude mcp add --transport http \
  --client-id YOUR_CLIENT_ID --client-secret \
  --callback-port 8080 \
  asana https://mcp.asana.com/v2/mcp
```

It adds Asana's V2 MCP server at `https://mcp.asana.com/v2/mcp` to Claude Code under the name `asana`, using the `http` transport. Replace `YOUR_CLIENT_ID` with the Client ID of the OAuth app you created in the Asana developer console. The `--client-secret` flag takes no value here, since it triggers a hidden prompt for the secret. That prompt needs a real terminal, which is why the Asana plugin's `/asana-setup` command has you run this instead of Claude.